During a code review, Arjun notices that a colleague's function reads `id` from the reply after removing a Claude chat, while another function reads `claude_chat_id`. He wonders whether the two can ever disagree and which one the team should settle on.

In the response of the Claude API's Delete chat compliance endpoint (`DELETE /v1/compliance/apps/chats/{claude_chat_id}`), `id` is deprecated. It always holds the same value as `claude_chat_id`, which is the field to use instead. A successful reply shows the duplication:

```json
{
  "claude_chat_id": "claude_chat_abc123",
  "id": "claude_chat_abc123",
  "type": "claude_chat_deleted"
}
```

Switching the colleague's function to `claude_chat_id` changes nothing about the value it gets, and it moves the code off the deprecated field. Arjun should avoid testing the change against a chat anyone needs, since the endpoint deletes the chat, its messages and its files permanently.